The `user.interrupt` event, when it arrives during an active outcome in Claude Managed Agents (beta), pauses that outcome and marks it with `result: "interrupted"`. An outcome is a task that the agent revises until a grader finds its rubric met. After the interrupt the session is `idle` and can take either a new outcome or a conversational turn. A session paused at its budget behaves differently: it accepts the interrupt, ignores it, and keeps the outcome active.